The Console Admin API key and the Enterprise Admin API key differ in how far they reach. A Console Admin API key is created in a Claude Console organization (`platform.claude.com`) and offers no scopes to choose, so whichever program holds it can manage that entire organization. An Enterprise Admin API key serves a Claude Enterprise organization on `claude.ai`, and its reach is limited to what its scopes allow.